Partway through a terminal session, a technical writer sees that Claude has changed one of the skills that came over from her claude.ai account. She likes the change and asks herself whether her account now holds the improved version.

It does not yet. Skills enabled on a claude.ai account sync to Claude Code terminal sessions signed in with the same account, but an edit that Claude makes to a synced skill in the terminal isn't saved to the account. Claude Code reports this when it happens: it tells the user that the change isn't saved to their account, and it tells them how to save it.

To keep the edit on claude.ai, the writer reads the message from Claude Code and follows the saving instructions that it gives.